Saying `localhost`, `JSON`, `OAuth`, or `regex` aloud in a Claude Code prompt produces the right term, since the speech recognition is adapted to the words developers use. The name of the git branch and of the current project are supplied as hints without any manual step. Whether you hold a key to record or tap to start and send, Claude Code voice dictation uses this coding-vocabulary tuning.